A market-research assistant uses Claude with web search and code execution. Its developer wants spend broken into tokens versus tools, but her cost query already groups by five dimensions, the maximum for `group_by[]`.

She can still add the split. The cost endpoint of the Usage and Cost Analytics API (beta), `GET /v1/organizations/analytics/cost`, has two extra dimensions that the usage endpoint lacks. `group_by[]=cost_type` splits each row into one row for every cost type, including `tokens`, `web_search`, and `code_execution`. `group_by[]=token_type` splits token cost into one row for every token type, such as `cache_read_input_tokens`. Neither counts toward the five-dimension limit.

One consequence affects her paging code. The `limit` parameter doesn't apply to these two dimensions, so a page can hold more than `limit` rows. A check that assumes a page never exceeds `limit` would fail on such responses.